**Managing who belongs to a workspace through the Claude API (beta)**

Listing, creating, getting, updating and deleting the members of a workspace are five separate operations in the Claude API, each with its own endpoint in the beta organization reference:

```
GET    /v1/organizations/workspaces/{workspace_id}/members
POST   /v1/organizations/workspaces/{workspace_id}/members
GET    /v1/organizations/workspaces/{workspace_id}/members/{user_id}
POST   /v1/organizations/workspaces/{workspace_id}/members/{user_id}
DELETE /v1/organizations/workspaces/{workspace_id}/members/{user_id}
```

In that order, they are named List Workspace Members, Create Workspace Member, Get Workspace Member, Update Workspace Member and Delete Workspace Member. The reference groups them on its Members page for workspaces.